Sometimes the text for a string field in a Claude API request already lives in a file on disk. From a terminal, a developer can point at that file and have its contents placed into the field as the request is built. The `ant` CLI does this inlining through an `@path` reference, one of the conveniences it offers in comparison with `curl`.